**Hours of backoff and still "Captured content is temporarily unavailable" for an org with its own encryption key. Should I shut down the whole Compliance API export?**

Stop only the part that reads that organization's transcripts. When this 503 keeps recurring on the local session messages endpoint for an organization that uses a customer-managed key, treat it as persistent. End the walk through that organization's transcripts and look up the key's status in your key management service.

The rest of the export can continue. Transcripts in your other linked organizations are unaffected, and so is session metadata everywhere, including for the organization with the key. When you retry on a later run, begin each session's walk without `page`, because messages page cursors expire 24 hours after the walk's first page.